Microsoft Foundry, when hosted on Azure, has no Claude Fable or Claude Mythos entry for compaction and preserved thinking. This Messages API beta allows thinking blocks to remain valid in turns that come after a compaction block, the summary of earlier messages written by the API. The Azure-hosted list draws only on the Opus, Sonnet, and Haiku families and contains four models: Claude Opus 5.5, Claude Sonnet 5.6, Claude Sonnet 5.5, and Claude Haiku 5.5.